`skills/pre-meeting/templates/pre-meeting-template.md` is the document template that the `/pre-meeting` skill fills in. The skill belongs to Claude for Financial Advisors, Anthropic's plugin published in the GitHub repository anthropics/claude-for-financial-advisors. The template's title reads "[Client Household Name] — [Timeframe] Review Prep". An Executive Summary and a Data Note come first. Numbered parts follow, and the first four are Client Snapshot, Relationship Signals, Since We Last Met and Portfolio Review.